**A smaller import for apps that bundle the Agent SDK**

Developers who bundle the Claude Agent SDK for TypeScript into their own app have had a reduced entry point available since release 0.3.282. It suits code that needs queries, MCP tool helpers, session mutations or `resolveSettings`. Because it relies on the app's own installed copies of zod and the MCP SDK, those come from the project's dependencies. The import path is `@anthropic-ai/claude-agent-sdk/core`.